`client.messages.batches.create` submits a Message Batch in the Claude API Ruby SDK. Its `requests:` argument is an array of hashes, each with a `custom_id` that labels the request and a `params` hash holding the message parameters, such as `model`, `max_tokens` and `messages`.

```ruby
batch = client.messages.batches.create(
  requests: [{
    custom_id: "request-1",
    params: {
      model: :"claude-opus-5-6",
      max_tokens: 16000,
      messages: [{ role: "user", content: "Summarize climate change impacts" }]
    }
  }]
)
```